A ski resort's guest services agent kept handing tasks to helpers after the developer cleared its delegation setting with `null`, intending to switch it off for the quiet season. In Claude Managed Agents (beta, header `managed-agents-2026-04-01`), `null` in an update means "take the default." For `subagents` (delegating to other agents) and `workflows` (dynamic workflows, which run many agents in the background), the default under `multiagent_20261001` is enabled, so `null` turns them on. The off switch is an explicit disabled type:

```json
{
  "multiagent": {
    "type": "multiagent_20261001",
    "subagents": {"type": "disabled"},
    "workflows": {"type": "disabled"}
  }
}
```

Each setting then stays off until an update turns it on again. Later updates that omit it leave it disabled, whereas one that sends `null` re-enables it. The `multiagent_20261001` type is not available on Amazon Bedrock.